Dash0 is a plugin listed in the Claude plugin marketplace on claude.com, and its maker is the company of the same name, Dash0. The plugin provides OpenTelemetry observability for Claude Code sessions. Observability here means having a record of what happened during a session, and the plugin produces that record in the form of OpenTelemetry traces.